**I heard Lex picked up 25,000 users in its first month with AI features. Is that right?**

The number is right, but the time frame was much shorter. Anthropic's case study on Lex, the AI-powered writing platform that uses Claude, reports 25,000 new signups within 24 hours of launching its AI-powered features. The case study presents this as part of its claim that adopting Claude immediately boosted growth and user satisfaction for Lex. The figure counts signups, and it covers that first 24-hour period.